The head of quality at a medical device maker is wary of AI tools that answer regulatory questions from memory. Before his team adopts one, he wants to know where its answers come from and whether each statement can be traced to a regulator's records.

Rhizome AI's listing in the Claude Marketplace addresses this directly. It calls Rhizome an "AI Regulatory Coworker" and says that it researches comprehensively in order to answer based on facts it can directly tie to more than 130 indexed health authority databases. As the listing describes it, then, the grounding is a fixed set of indexed databases. The figure of over 130 databases is Rhizome's own statement. He can add the plugin to Claude from claude.com/marketplace/plugins/rhizome-ai using the "Add to Claude" button.